Two questions test whether an app store privacy label has gone stale. When was it last updated? Does it agree with the current privacy policy on data categories, purposes and sharing? A revised policy paired with an unchanged App Store label is described as a material inconsistency that regulators can see, since Google Data Safety and Apple App Privacy (the "nutrition label") are said to be self-declared and enforceable by the FTC. These claims and checks come from policy-monitor, a skill in Anthropic's privacy-legal plugin.